**Finding changes to a workspace's API spend limit**

To see when the API spend limit for a whole workspace was put in place, given a new amount, or removed, search the Claude Compliance API activity feed for `workspace_spend_limit_created`, `workspace_spend_limit_updated` and `workspace_spend_limit_deleted`, respectively. Edits to the list of people who receive that workspace's spend limit alert emails are recorded under a separate type, `workspace_spend_limit_alert_emails_updated`.

```
GET /v1/compliance/activities?activity_types[]=workspace_spend_limit_alert_emails_updated
```